A failed check inside a tool should leave the agent with something usable: a message it can either act on or explain to the user. To get there, the tool itself verifies its preconditions, the conditions it checks internally, and every check is planned together with the message that comes back when it fails. Anthropic's single-agent-loop-kit records these pairs in a table with the columns Check and Message returned, part of its tool spec template at `skill/templates/tool_spec.md`.